"What do we gain, and what could we lose?" asks the lead of a fitness-tracker app team. A colleague has proposed pushing their Claude Haiku 4.5 agent to check with a stronger model before it writes anything.

The proposal concerns the beta advisor tool (`advisor_20260301`), where an executor model consults an advisor model mid-task, and Anthropic's alternative system prompt block for Haiku coding workloads. Two internal Anthropic measurements apply, both against the tool's built-in default:

- On a coding benchmark, Haiku pass rates rose by roughly 7.5 percentage points.
- On a browse-comprehension benchmark (n = 1,266), accuracy fell by roughly 4 percentage points.

Both results came from close variants of the block. For the coding result, the carve-out exempting read-only commands from the block's "Hard rule" (consult before the first write) was added after measurement. Predominantly coding agents should adopt the block. Agents with substantial lookup should keep the standard blocks or gate by workload type.